**From running stack to claude.ai entry**

With the stack of a Claude Enterprise MCP tunnel running, each server still has to be added in claude.ai, and that is an Owner's job. First check whether the OAuth authorization server is internal or has a source-IP allowlist that blocks Anthropic, since some of those cases replace the standard steps. Otherwise, send the Owner the URL, the authentication settings and any OAuth client ID. The Owner creates a custom connector (type **Web**, if prompted) with **Tunnel OAuth configuration** off, starting from **Add** or **Add connector** under **Organization settings > Connectors** and finishing with **Add**.